**Tag, hash and comment paths under a Sentry issue**

The `sentry-api` skill reference in Anthropic's claude-tag-plugins repository lists these Sentry sub-paths under `/api/0/organizations/{org}/issues/{issue_id}/`. `tags/` returns tag keys with counts, `tags/{key}/` returns the top values for one tag, and `tags/{key}/values/` returns all values, paginated. `hashes/` returns grouping hashes, used for un-merge. `comments/` holds the issue's notes and supports GET and POST, with this POST body:

```json
{"text": "..."}
```